**Q: Where do I tell Anthropic's knowledge-work engineering plugin about my team and stack, and what if I skip that?**

The engineering plugin in anthropics/knowledge-work-plugins is personalized through a local settings file that you create at `engineering/.claude/settings.local.json`. Its example has seven fields:

```json
{
  "name": "Your Name",
  "title": "Software Engineer",
  "team": "Your Team",
  "company": "Your Company",
  "techStack": ["Python", "TypeScript", "PostgreSQL", "AWS"],
  "defaultBranch": "main",
  "deployProcess": "canary"
}
```

Skipping the file is fine. When the settings are not configured, the plugin asks for this information interactively.